**Q: I'm new to Claude Code cloud sessions. Where is the switch that turns on caching, so my toolchain isn't reinstalled every time?**

There is no switch. Environment caching is automatic, and you have no snapshots to manage. The setup script, a Bash script that runs before Claude Code launches, executes the first time you start a session in an environment. Anthropic then snapshots the filesystem, and later sessions begin from that snapshot with dependencies, tools, and Docker images already on disk, skipping the script step.

The snapshot depends on timing: setup has to finish within roughly five minutes, or the environment isn't cached. A script that contains `with-network-secrets` can also run again in each new session.